# Action URLs in the Claude API's Beta User Profiles

The Claude API's beta user profiles include an endpoint named Create Action URL. Calling it creates a link, and that link sends the profile's end customer to the Verification Portal. The endpoint uses the `POST` method and carries the identifier of the user profile in its path:

```
POST /v1/user_profiles/{user_profile_id}/action_urls
```

The `{user_profile_id}` segment names the profile concerned, so the link is meant for the end customer of that profile.

## What the person who opens the link does

The beta API reference describes the action attached to such a URL with a type called `BetaUserProfileAction`. This type stands for the action that the person who opens the URL takes. It is discriminated by `type`, which means that the value of the `type` field tells which kind of action an object is. Its definition is:

```
BetaUserProfileAction = BetaUserProfileEnrollEndUserAction
```

The right-hand side of this definition names one variant, the object `BetaUserProfileEnrollEndUserAction`.

## The enrollment action

A `BetaUserProfileEnrollEndUserAction` object expresses that the end-user whom the profile represents enrolls in a program. Its discriminating field has a fixed value:

```
type: "enroll_end_user"
```

An action whose `type` is `"enroll_end_user"` is therefore the enrollment action, taken by the person who opens the link that the beta Create Action URL endpoint created.